Priya tests web services for a living, and she wants to package everything her team knows about API testing into one place: long guides, sample tests, a runner script and a template. She worries that cramming it all into one file will bury the essentials.

The plugin-structure skill, part of the plugin-dev plugin in anthropics/claude-plugins-official, describes a pattern for Claude Code plugins called "Skill with Rich Resources" in its component-patterns reference. A single skill directory holds every resource type, each with its own job. `SKILL.md` gives the overview and says when to use the other resources. `references/` holds detailed guides that are loaded as needed. `examples/` holds copy-paste code samples, `scripts/` holds executables such as test runners, and `assets/` holds templates and configurations.

```
skills/
└── api-testing/
    ├── SKILL.md
    ├── references/
    │   └── rest-api-guide.md
    ├── examples/
    │   └── basic-test.js
    ├── scripts/
    │   └── run-tests.sh
    └── assets/
        └── test-template.json
```